**Which strings can I put in `role` when updating a member?**

I'm building a dropdown for an internal tool that calls the Claude API's Update User endpoint. I want to hard-code the choices. What are they, and will every one of them work for us?

**Answer:** The `role` body parameter holds the User's new role, and it has five possible values: `"billing"`, `"claude_code_user"`, `"developer"`, `"managed"` and `"user"`. No organization gets all five, because the accepted values depend on the organization type. Console and API organizations take `user`, `developer`, `billing` and `claude_code_user`. Claude Enterprise organizations take `user` and `managed`, and setting `managed` needs the `write:rbac_groups` scope on top of `write:members`. Fill your dropdown with the subset that matches your organization type.